**We're an AWS shop. One engineer's config for Claude Fable 5.2 has a long dotted model name and another's has a short one. Who has the typo?**

Possibly neither of them. AWS has two routes to Claude Fable 5.2, and each expects its own model ID, the string that names the model in a request:

| AWS route | Model ID |
| :---- | :---- |
| Claude Platform on AWS | `claude-fable-5-2` |
| Amazon Bedrock (bedrock-runtime) | `global.anthropic.claude-fable-5-2` |

Check which route each config targets. The short ID belongs in a service that calls Claude Platform on AWS, while a service that goes through Amazon Bedrock (bedrock-runtime) needs the longer form with the `global.anthropic.` prefix. A config is wrong only when its ID doesn't match that table for the route it uses.